**Staying under a budget in Claude Code**

A budget that has to hold calls for a control the user configures, one that doesn't rely on Claude's choices. Effort level doesn't qualify, and neither does the pace Claude sets for itself, since both are non-deterministic influences on spending in Claude Code. The deterministic choices are a spend limit set by the user, or running with `-p` and adding `--max-turns` or `--max-budget-usd`.